A developer who wants to go from a test result to the code probably responsible for it can use one particular part of the Qlane plugin for Claude. It surfaces the defects and the failing or blocked cases that Qlane recorded for a pull request or a recent test run, together with reproduction steps and evidence, and then looks in the repository for the likely cause. In the Claude marketplace listing for Qlane, this component is named bugs.